An Admin API key with the `read:academy` permission has two properties that suit unattended use: it doesn't expire, and it isn't tied to a person. As a result, an eligible Claude Enterprise organization's systems can read Claude Academy enrollment records without anyone signed in. The organization's primary owner is the one who creates the key.